No direct agreement with the platform, no match on Anthropic's eligibility list while Anthropic's approval is still outstanding, or a `rejected` value in the user profile's `programs.efs.status` field: these three situations come up at different points of Enterprise Frontier Safeguards (EFS) onboarding, yet they end the same way. In each one, the platform handles that party as a customer without EFS. In the C# and Go SDKs the status field is named `Programs.Efs.Status`.